**Q: If I enable `permissions.blockWritesOutsideWorkingDirectories`, Claude Code can't write anywhere outside my project, correct?**

That overstates what the key covers. While it is on, Claude Code refuses `Write`, `Edit`, and `NotebookEdit` calls that target locations outside the working directories, apart from some of its own files. This holds in every permission mode, including `bypassPermissions`, and it requires Claude Code v2.1.314 or later.

The key does not limit shell commands, MCP tools, or the programs that hooks run. A shell command that writes outside your project is therefore not stopped by this setting. To limit where shell commands write, use sandboxing alongside it.